# Reading `server.conf` and `oidc-discovery-provider.conf` side by side

Two SPIRE configuration files determine whether Anthropic can validate a JWT-SVID (a SPIFFE identity issued as a signed JWT) when a workload uses Workload Identity Federation in `discovery` mode to reach the Claude API. The snippets contain only the federation-related settings, not complete deployments.

SPIRE Server:

```text
server {
    trust_domain         = "prod.example.com"
    jwt_issuer           = "https://oidc-discovery.prod.example.com"
    default_jwt_svid_ttl = "5m"
    # ...
}
```

OIDC Discovery Provider, the standalone service that publishes the discovery document and JSON Web Key Set (JWKS):

```text
domains = ["oidc-discovery.prod.example.com"]

server_api {
    address = "unix:///run/spire/sockets/private/api.sock"
}

acme {
    email        = "platform@example.com"
    tos_accepted = true
}
```

- **`jwt_issuer`** must be present and must hold the provider's public URL. Its value becomes `iss` in each token the server issues.
- **`domains`** must include the same hostname, written here without the scheme. Anthropic looks up the federation issuer that matches `iss` and fetches keys through that issuer's discovery document, so a disagreement between the two files breaks the chain. The URL they share is the one to register with Anthropic.
- **`default_jwt_svid_ttl`** sets the default token lifetime.
- **`server_api`** attaches the provider to SPIRE Server's API socket, which is privileged and which the provider has to be able to reach. The provider also accepts a `workload_api` block with `socket_path` and `trust_domain`, which gets the bundle from a SPIRE Agent's Workload API. Choose that block if the provider should be denied Server API access or sits on a node with no route to the Server.
- **`acme`** turns to the provider's built-in ACME support for TLS termination. The provider serves over HTTPS, and the alternative is a load balancer in front of it that terminates TLS.